Andrew Crowder, Vice President of Engineering and CISO at Carta Healthcare, described in Anthropic's case study why his company avoided conventional hospital data integration. He said traditional data extraction and integration workflows inside hospitals "are notoriously brittle, vary widely from system to system, and often break when electronic medical records are upgraded." Carta, he said, needed an approach that insulated it from these inconsistencies and let it deliver value "without being tied to fragile, site-specific processes."